# Glossary of identifiers and protected values in the Claude Tag API

The Claude Tag API changes the settings that govern Claude in Slack. It is a beta feature for Claude Enterprise organizations only.

**Beta header.** The value is `experimental-claude-tag-2026-10-21`.

**Enterprise Admin API key.** This is the credential that the API's Python examples expect. They build the client with `anthropic.Anthropic()` and need the key in the `ANTHROPIC_API_KEY` environment variable.

**`slch_` ID.** The Claude Tag API's own identifier for a Slack channel, such as `slch_011CZkZmRt4vNq8sHbYw2KdX`. A channel update takes this ID.

**`slws_` ID.** The API's identifier for a Slack workspace, such as `slws_011CZkZnWa7xPc3uJfZe5LgT`. List Slack Workspaces returns it, and a workspace update takes it.

**Slack IDs.** The identifiers that Slack itself assigns, such as `T01ABCD2EFG` for a workspace and `C05HJKL6MNP` for a channel. They go into the `slack_workspace_id` and `slack_channel_id` filters when you list channels to find a `slch_` ID.

**Clearing.** Setting a value to `null` so that the channel or workspace inherits it again. Two stored values can't be cleared this way, and the next two entries describe them.

**Reply mode.** The setting for how Claude takes part in a channel. If a reply mode is stored, a request that clears it gets a `400` response.

**Restricted runner pool.** An environment that only some members may use. An organization owner chooses it in claude.ai. When the stored environment is a restricted runner pool, a request that clears it also returns `400`.